During a design review for a climbing-gym membership app, a colleague asks what happens if the coding agent writes a debug script that prints every environment variable and config file. Would the GitHub token show up in the output?

With a `github_repository` resource in Claude Managed Agents, it would not. The GitHub Personal Access Token passed as `authorization_token` is never placed inside the session container. `git pull`, `git push` and GitHub REST calls against the attached repository are routed through an Anthropic-side git proxy, which injects the token after the request has left the sandbox.

The agent runs ordinary `git` commands through `bash` and the proxy authenticates them. Since the token is absent from the container, no code running there can read or exfiltrate it, and that includes scripts the agent writes itself. The developer only has to supply the token in the resource entry at session creation.